**Worked example: tracking and capping Claude Code spend on Amazon Bedrock**

A platform team runs Claude Code through Amazon Bedrock so that billing stays with AWS. Finance asks what the tool costs and wants a cap for each developer.

*Finding the cost.* The spend report in analytics settings supplies per-user numbers on Teams and Enterprise plans. Cloud providers expose spend through their own tools, so this team opens AWS Cost Explorer. The equivalents are GCP Billing on Google Cloud and Azure Cost Management on Azure.

*Seeing activity.* For detail on sessions, tools, and tokens, the team uses Claude Code's usage monitoring, an OpenTelemetry export that is available on every provider, Bedrock included.

*Capping spend.* Third-party clouds offer two routes: the cloud's budget controls, or a Claude apps gateway with per-user spend limits. Because finance asked for a cap per person, the team picks the gateway.

*What the gateway changes.* A self-hosted Claude apps gateway sits between developers and the provider and records a per-request audit log with identity from the identity provider (IdP). Anthropic recommends a gateway, either this one or another LLM gateway, when an organization needs request-level audit logging or routing by data sensitivity. Sessions that go through a gateway aren't eligible for Claude Code's HIPAA configuration.

*Data use.* Cloud provider plans, like Team, Enterprise, and Claude API plans, are ones on which Anthropic doesn't train models on code or prompts. The provider, Amazon Bedrock here, determines retention and compliance posture.